**Briefing for supervising attorneys: limits of the /deadlines skill**

The legal-clinic plugin in the GitHub repository anthropics/claude-for-legal includes `/deadlines`, a skill that records case deadlines for a law school clinic. The skill states several things it does not do, and those tasks stay with students and supervisors.

**Calculation.** Deadlines are not computed from triggering events, such as service of a complaint. The student works out the date under the governing rule and logs it. The skill gives its reason in these words: "Doing the math autonomously creates a liability the skill shouldn't own; rules vary by jurisdiction and court."

**Local rules.** If a student logs a due date that contradicts local rules, the skill says it doesn't catch the conflict. It offers this as another reason to calendar any non-routine deadline with the marker `[VERIFY: confirm against local rule]`.

**Filing and service.** The skill tracks dates and nothing more. It neither files nor serves documents, and filing takes place outside the plugin.

**Notifications.** No scheduled notifications exist, and the report does not push anything to users. The skill notes that a scheduled cron could be added later, but that it would need explicit professor opt-in for each clinic.

**How warnings reach people.** The warning days are read from `~/.claude/plugins/config/claude-for-legal/legal-clinic/CLAUDE.md`, the clinic's configuration file, and the default is 14, 7, 3 and 1 days. Warnings don't surface by themselves, because the plugin has no scheduled or agent behavior. Whenever someone invokes `/deadlines`, the report pulls forward anything that has hit a warning threshold. Invoking `/status` has the same effect, since it routes to `/deadlines` for deadline checks.